**Choosing a faster-starting status line program on Windows**

For a quicker start on Windows, the status line program in Claude Desktop on third-party (3P) can be a `.cmd` or `.exe` file. Start time matters because the program, which prints organization text above the message box, is stopped after 10 seconds. The file type prone to that timeout is the `.ps1` script, which may start slowly in the first few minutes after a user first opens the app. When the line shows up following a later turn or a return of focus, no change is required.